Resending thinking content to the Claude API in a form that differs from the original response can cause a rejection. A position such as `messages.1.content.0` at the start of the error message identifies the block at fault. The message goes on to say that `thinking` or `redacted_thinking` blocks in the latest assistant message cannot be modified. The status is 400 and the type is `invalid_request_error`.